Before adding a long-running restocking agent, the developer of a bakery-chain ordering system writes a checklist. One line reads, "See every request to the agent in our traces." The chain reaches Claude through Google Cloud, but nobody noted which of the two offerings it uses.

That detail decides the checklist item, because support for OpenTelemetry tracing in the Anthropic SDK differs between them:

| Offering | APIs listed for SDK tracing |
| --- | --- |
| Claude Models on Google Cloud (Anthropic managed) | Messages API, Managed Agents |
| Claude Models on Google Cloud (Google managed) | Messages API only |

Wherever an API is listed, all models are covered. Existing Messages API calls can therefore produce spans, timed records of each request, on either offering. For an agent built on Managed Agents, the Anthropic managed offering is the one to choose. There the SDK traces requests that the code sends, such as events to a session.